**Reviewer's notes: how far four Claude API findings can be stretched**

A colleague's proposal cited four Anthropic measurements on changing a conversation midway. These notes record the conditions behind each.

**Claim: lowering effort is safe for the prompt cache.** The October 20, 2026 test does not support this for a top-level change. On a conversation of about 101,000 tokens, moving to `low` on Claude Fable 5.1 and Claude Sonnet 5.5 read only the 20,000-token system prompt and wrote 81,000 tokens. Moving to `high` on Claude Opus 5.5 and Claude Haiku 5.5 did the same. Two conversations per model agreed.

**Claim: a beta header can first appear mid-conversation.** Well supported for caching. A first per-message effort change may add such a header, and on October 21, 2026 all 54 such requests read what the previous request had cached. All four models were tested at 5,000 tokens; Claude Fable 5.1 was not tested at 100,000. Fifteen system messages without a beta header also read the full cache.

**Claim: trimming an old user turn is harmless.** Contradicted, on a small sample. On November 9, 2026, with adaptive thinking and `prefix_mismatch_behavior` set to `"error"`, deleting a text block from an earlier user turn returned a 400 error on Claude Opus 5.5 and Claude Fable 5.2. The conversation had no compaction, and each model had one conversation of each kind.

**Claim: $0.81 is the control for the triage-agent sessions.** Only with a caveat. That figure is the no-change arm on Claude Sonnet 5 from August 24, 2026, with five sessions per arm, priced from usage fields at list prices. It held default effort throughout, whereas the arms making cache-breaking changes began at low effort, so the totals differ in more than caching.